An organization that looks up claude.ai project IDs through the Compliance API and then tags those projects with the project tag endpoints (beta) should use two keys. One key sets the tags, and a different key does the lookup. The reason is that the lookup needs a scope that opens all of the organization's chats, files, and projects to reading: `read:compliance_user_data`.